`anthropic-fast-output-tokens-limit` and `anthropic-fast-input-tokens-limit` are Claude API response headers that state the maximums of the fast mode rate limit. The first gives the most fast mode output tokens allowed per minute, and the second gives the most fast mode input tokens per minute. Fast mode is the premium setting, requested with `speed: "fast"`, that raises output tokens per second on supported Claude models.